**Why an edited skill doesn't load right away in Claude**

After one file in a skill is edited, added or deleted on an MCP server, Claude may be unable to load that skill for several minutes. On a directory connector, or on a custom connector in an Enterprise organization that has security scanning turned on, the edit produces a new version, and Claude's attempt to load it sets off a fetch of the listed files from the server. Loading waits for the result, which may be a block. This process is Anthropic's skill scan.